**Parent organization settings in the Compliance API activity feed**

The Compliance API on Claude Platform lists activities for a tenant at `GET /v1/compliance/activities`. The tenant is the caller's parent organization, or the organization itself when it has no parent. When a parent organization's settings are updated, the feed records an activity of type `parent_organization_settings_updated`, whose object is named `ParentOrganizationSettingsUpdated`.

Two fields carry the substance of this activity. `parent_organization_id` names the parent whose settings changed, and `updates` is an array holding the setting changes applied in that update. An entry in the array is one of four kinds: `Name`, `ClaudeForIntuneBrowserSSOEnabled`, `MicrosoftLoginDomains` or `ComplianceKeysDisabled`.

All four kinds describe a change as a pair. `previous_value` is the setting immediately before the change, and `current_value` is the setting immediately after it. The data type of the pair depends on the kind. A `name` entry records a renamed parent organization, so both of its values are strings.

Two kinds describe on/off switches, and their values are optional booleans that can also be null:

- `claude_for_intune_browser_sso_enabled` tracks the parent-level setting that turns on browser single sign-on (SSO) for Claude for Intune. The setting covers all of the parent's organizations.
- `compliance_keys_disabled` tracks the setting that stops the parent organization's owners and admins from creating API keys with compliance access.

The second switch has a narrower reach than its name suggests. It governs the creation of keys by the parent's owners and admins. Keys that already exist aren't affected, and neither are the keys of the organizations under the parent.